A developer whose team does not work in JavaScript needs the steps for proving that a request to their chat bot really came from Zoom, independent of any language. The Zoom plugin's Team Chat webhook guide, from a partner-built Claude plugin, gives the signature check for Zoom Team Chat webhooks as a flow:

```
1. Extract signature and timestamp from headers
2. Construct message: "v0:{timestamp}:{JSON body}"
3. Calculate HMAC-SHA256 with secret token
4. Compare calculated signature with header signature
5. Accept if match, reject if mismatch
```

The signature comes from the `x-zm-signature` header and the timestamp from `x-zm-request-timestamp`. The HMAC-SHA256, a hash keyed with the secret token, is written as a hex digest. The header value carries a prefix, so the server accepts the request only when the header equals `v0=` followed by that digest.